A marketing agency's provisioning tool builds requests from a spreadsheet of repositories and plugins for Claude in Slack. Some rows fail with `400`, no error code appears, and the tool retries them in a loop.

The rows need correcting instead. In the Claude Tag API (beta, Claude Enterprise organizations only), a `400` without a code says that the input is invalid or that the operation doesn't apply to the channel, workspace, Bundle or organization in question. The error message names what to fix, so the tool should show it to the operator.

For a Claude Tag Bundle, which holds repositories, plugins, credentials and domain entries, examples of invalid input are:

* a repository entry that matches none of the accepted repository entry forms
* a plugins request containing an unknown field
* an added plugin entry that is something other than a plugin ID